**Vision and its neighbors in the Claude Platform feature set**

Vision is how Claude reads and analyzes images that a developer sends. Image input is supported by Claude Fable 5.2, Claude Opus 5.6, Claude Sonnet 5.6 and Claude Haiku 5.5. Other Claude Platform features and tools include thinking, web search, file handling, streaming, computer use, fast mode and prompt caching.